The run-and-return cycle of the Claude API bash tool is the repeated exchange in which an application executes a requested command and sends its output back as a `tool_result`. After each result, Claude does one of two things: it requests a further command in the same shell session, or it completes its answer. The cycle continues for as long as the response's `stop_reason` is `tool_use`, so the application checks that field on every response.